**Which requests can pause to ask for more input**

Priya maintains an MCP (Model Context Protocol) server for a library catalogue. One of her tools already stops midway to ask the patron which branch they mean, and she wants every other request handler to do the same.

Her tool is using Multi Round-Trip Requests (MRTR), introduced in the MCP 2026-07-28 specification. Under MRTR, a server that needs more information answers with an `InputRequiredResult`, and the client retries with the answers. The specification limits where this is allowed. A server MAY send `InputRequiredResult` in response to three client requests:

- `prompts/get`
- `resources/read`
- `tools/call`

On any other client request, the server MUST NOT send one. Priya can therefore add the branch question to her prompt and resource-reading handlers as well as her tools, but the remaining handlers have to respond without an `InputRequiredResult`.